**Minimal Python example of Sonnet 5.5 thinking with readable reasoning?**

*Need a working Messages API call. Want to see the reasoning text and set effort.*

This request to Claude Sonnet 5.5 with the Anthropic Python SDK does both:

```python
import anthropic

client = anthropic.Anthropic()
messages = [{"role": "user", "content": "Explain quantum computing."}]

response = client.messages.create(
    model="claude-sonnet-5-5",
    max_tokens=16000,
    thinking={"type": "adaptive", "display": "summarized"},
    output_config={"effort": "high"},
    messages=messages,
)
```

`"type": "adaptive"` lets the model choose how much to think. `"display": "summarized"` returns a summary of the reasoning in the thinking blocks. It matters because `display` defaults to `"omitted"` on Claude Sonnet 5.5, which gives you thinking blocks with empty text while the thinking tokens are still billed. The `effort` value sets how hard Claude thinks, and `"high"` is the default level.